An engineer building an internal dashboard for a logistics firm has scattered checks on Anthropic's access records and wants one scheduled job in the correct sequence. The Access Transparency transparency log (beta), read through the Compliance API, is verified in eight ordered steps:

1. Fetch the verifier key set.
2. Establish the latest checkpoint, the signed statement committing to all entries so far.
3. Check its origin line, which identifies the organization's log.
4. Verify its signatures.
5. Prove the log is append-only.
6. Prove each new event is included.
7. Re-check events seen before.
8. Save the verified checkpoint and a record of each verified event.

The last step has two purposes. The saved checkpoint and records are the team's evidence, and they are the starting point for the next run, which requests its consistency proof from the saved tree size.